A sixth-grade teacher opens his three new world-history worksheets and finds sentence starters and a word list on all of them, including the one for his strongest readers. He wonders whether that is a mistake.

It matches the design of Anthropic's `k12-lesson-differentiation` skill. Rule R8 of its social studies reference lists defaults that Claude applies silently when the teacher has not specified otherwise:

- **Tiers:** below / at / above
- **Number of levels:** 3
- **Scope:** the full lesson, meaning all phases plus the exit ticket
- **UDL features:** sentence stems and a vocabulary glossary in all three student worksheets

The reference is explicit that these UDL features, the supports shared across tiers, are not for the Below tier only. The stems and glossary on his Above worksheet are therefore intended. Because the defaults cover only what was left unspecified, they don't apply to choices he has already stated.